An escape, a newline, or another control or bidirectional-formatting character isn't allowed in the name of a Claude Code marketplace or plugin and has to be taken out. Claude Code versions earlier than v2.1.247 described such a marketplace name only with `Marketplace name impersonates an official Anthropic/Claude marketplace`. The specific errors from `claude plugin validate` are `Marketplace name cannot contain control or bidirectional-formatting characters` and `Plugin name cannot contain control or bidirectional-formatting characters`.